Finding behaviors in a conversation transcript that are worth preventing with hooks is the job of a dedicated agent in the Hookify plugin for Claude. A typical moment for it to be used is when the user invokes `/hookify` with no arguments, the form of the command that auto-generates rules from corrected behaviors. The agent is called conversation-analyzer.